**Correcting a product spec in the middle of a Claude session**

A sales assistant built on the Claude Messages API learns at turn eight that a product spec in its prompt is outdated. One fix overwrites the old text, and the other adds a fresh message carrying the corrected spec. The added message is the right approach on Claude models with preserved thinking. With those models, a request that modifies content sent earlier and also returns thinking blocks can fail with a 400 error, so mid-conversation updates should travel as new messages.